**Hi! First OAuth project here. In my Python code for signing in with Claude, I post to the PAR endpoint and then grab `request_uri` from the JSON. Is an error check needed in between?**

Yes. When the pushed authorization request (your back end sending the sign-in values to `https://auth.claude.com/v1/oauth/par`) returns an error, the browser must not be redirected. With `httpx`, call `raise_for_status()` before touching the body:

```python
response = httpx.post("https://auth.claude.com/v1/oauth/par", json=body)
response.raise_for_status()  # on an error, do not redirect the browser
request_uri = response.json()["request_uri"]
```

In this snippet, `body` is the dict of request fields such as `client_id`, `state` and `code_challenge`. An error status raises an exception, so the code never gets as far as building the redirect. Keep in mind that this sign-in service is in beta and can change.